A `cse_` identifier names a remote session, one that runs in the cloud, in the Claude Compliance API. The endpoint `GET /v1/compliance/apps/sessions/remote/{session_id}/messages` expects the path value to be well formed in that format. When it is not, the response is 400 Bad Request rather than the 404 `Remote session not found.` The fix is to correct the ID and then resend the request.